**Network firewall outside a Claude Code runner VM**

A network firewall outside the VM, such as your cloud's, is the main egress control for self-hosted Claude Code runners that run directly on VMs behind the self-hosted Agent Proxy (public beta), if you have one. Configure it to allow outbound traffic only to the proxy and to the hosts that the VM's own services need, such as your secret manager. While direct access to the Anthropic API is open, allow the Anthropic API too.